**Exercises with answers: configuring vault credentials in Claude Managed Agents**

A vault holds credentials that Anthropic injects for an agent. An `mcp_oauth` credential authenticates an MCP server and may contain a `refresh` block. Within that block, `token_endpoint_auth` says how your OAuth client identifies itself to the token endpoint.

**1. Your OAuth client is public and was issued no secret. What goes in `token_endpoint_auth`?**
Use `{"type": "none"}`. Of the three permitted `type` values, it is the only one without a `client_secret`.

**2. Your client is confidential, and the provider expects the secret in the request body.**
Use `{"type": "client_secret_post", "client_secret": "..."}`.

**3. The client is confidential, but this provider expects HTTP Basic auth.**
Use `{"type": "client_secret_basic", "client_secret": "..."}`. Answers 2 and 3 carry the same secret and differ in how it is sent.

**4. You hold an access token and nothing to refresh it with. How long will the agent reach the server?**
It has access until that token expires. Omit `refresh` in this case. With a `refresh` block, Anthropic would post a `refresh_token` grant to `token_endpoint` before expiry and access would continue.

**5. You call the beta SDK method `client.beta.vaults.credentials.create(...)` twice, once for the Notion MCP server and once for a CLI that reads `NOTION_API_KEY`. What keys each credential?**
The MCP credential is keyed by the server URL, `https://mcp.notion.com/mcp`, given as `mcp_server_url`. The CLI needs an `environment_variable` credential, keyed by `secret_name`, here `NOTION_API_KEY`. That second type is not yet available in self-hosted sandboxes.